`evals/run_eval.py` is the eval runner for the support-desk example in Anthropic's single-agent-loop-kit repository. Passing it the `--help` flag shows the options it accepts. The script shares the `evals/` directory with the example's two eval files, `golden.jsonl` and `routing_accuracy.jsonl`. The example itself, found at `examples/support-desk`, is a runnable support desk for the fictional company Tamberwick Home.